**Sanity-check my math: a nightly job sends 10 million input tokens to Claude Sonnet 5.5 and gets 1 million back. What's the bill, and what could lower it?**

At base rates it comes to $30. Claude Sonnet 5.5 charges $2 per million tokens (MTok) of input and $10 per MTok of output, so $20 plus $10. Sent through the Batch API, which discounts both input and output by 50%, the same job costs $15.

Prompt caching is the other lever. A cache write costs $2.50/MTok for the 5-minute cache or $4/MTok for the 1-hour cache. A cache read costs $0.10/MTok, which on this model is 5% of the base input price. That percentage differs by model, so don't carry it over blindly.